**Saved my bucket choice, sent a few test calls, bucket's still empty. When does anything show up?**

Objects begin to arrive once your bucket selection takes effect. In a Claude Platform workspace with Enterprise Frontier Safeguards (EFS, currently in beta), look in the bucket chosen under **Sealed Safety Data storage**, at either prefix:

```
slab/
safeguards-data/slab/
```

These objects hold Sealed Safety Data: prompts, responses, and model reasoning encrypted in Anthropic's format, which your team can't read. Their arrival is the signal that matters, and it's reliable only when no other workspace already sends data to that bucket. With a shared bucket, ask your Anthropic account team before sending real traffic. Otherwise, keep to test requests with no sensitive data until 10 minutes after the first new object.